**Cost codes on private projects, set by a system**

Suppose a Claude Enterprise organization syncs cost codes from another system, and several claude.ai projects on its list are private. Being private doesn't exclude them: their project tags, the labels used to group spend in reports, can be both read and set through the beta project tag endpoints. Account for this when planning such an integration, because the access extends further than a person's does. The credential with that reach is the Enterprise Admin API key.